**Where the CA key ends up, option by option**

Inside the deployment is where the certificate authority (CA) key sits if a Claude Enterprise MCP tunnel uses a setup token, and the same holds when the engineer creates the CA under **Your own CA**. A team that wants the key kept elsewhere, and is prepared to build a dedicated CA and take on both issuing and renewing the proxy's certificate, has one remaining choice: **Your own server certificate**.